**Two codes I don't recognize from the Claude API: `compaction_block_misplaced` and `compaction_nothing_to_summarize`. Meaning?**

Both are 400 errors from on-demand compaction (beta `compact-2026-09-04`), where Claude returns a signed `compaction` block that stands in for the messages it summarizes.

`compaction_block_misplaced` says summarized messages are still sitting ahead of the block. Delete them so the block is first in `messages`. Threshold compaction works the opposite way, with its block after the summarized messages and the API dropping them, but here removal is your job.

`compaction_nothing_to_summarize` says `messages` contains no `user` or `assistant` content. An empty list is one example. Include at least one `user` or `assistant` message and send the request again.